# How the `/ai-inventory` Skill Assigns a Risk Tier

The ai-governance-legal plugin, kept in the GitHub repository anthropics/claude-for-legal, includes a skill called `/ai-inventory` that keeps a per-system register under the EU AI Act. Its classification walk-through first settles the organization's role. Step 2 then assigns the risk tier by asking what the system does and whether the use case falls into a regulated category. Five categories are checked in a fixed order, and the skill's descriptions of the law are summaries that a lawyer verifies against the current Act.

Category A is the set of Article 5 prohibited practices. On a match, Claude is instructed to set the tier to `prohibited`, flag the use case as stop, and route it to the governance team's prohibited-practice workflow.

Category B covers eight Annex III high-risk areas: biometric identification and categorization; critical infrastructure; education and vocational training; employment, worker management and access to self-employment; essential private and public services; law enforcement; migration, asylum and border control; and administration of justice and democratic processes. A match produces `high_risk`, with the area and subsection noted.

Category C is general-purpose AI (GPAI), which the skill defines as a model trained on broad data at scale, designed for generality and able to perform a wide range of distinct tasks competently. Systemic risk is added when cumulative compute exceeds 10^25 FLOPs or the Commission designates the model. These definitions are tagged for checking against Article 51 and the surrounding text.

Category D is limited risk, where transparency obligations apply. It holds chatbots interacting with natural persons, deepfakes, and emotion recognition and biometric categorization systems outside Article 5 scope. Category E, minimal risk, takes everything else.